**We left the credential-blocking checkbox on for our Claude Tag Google Cloud identity. That means Claude can't create keys no matter what, so we can be generous with IAM roles, right?**

That's not a safe assumption. **Block requests that mint new credentials** is selected by default in the **Connect a Google Cloud identity** dialog. With it selected, Agent Proxy, the component that attaches the Google credential to Claude's requests, refuses calls made with this identity to Google endpoints it recognizes as creating keys, tokens, or other credentials. It refuses them even if IAM would allow the call.

The block is best effort, though. It may not catch some calls that create or read keys, passwords, or tokens, and it doesn't replace least-privilege IAM. Keep the checkbox selected, and still grant only the roles Claude needs.